Jonah dreads the first minute of a call. He is a new business development rep, and he tends to fall back on the weather when he would rather start with something real about the customer's company.

The briefing guide for the weekly-prep-brief skill, in the partner-built Common Room plugin from Anthropic's knowledge-work-plugins repository, covers this among its week overview priorities, the situations Claude is told to flag prominently at the top of the brief. One item reads: "Recent company funding, product milestone, or strong community advocacy (use as opener)". If a company Jonah is meeting has recently raised money, reached a product milestone, or shows strong community advocacy, Claude is to flag it at the top of his weekly brief so he can begin the conversation with it. The same list also holds warnings such as expiring trials and churn risk signals.